`equivalence cases executed: N` is a line that the code-modernization plugin's `modernize-transform` command tells Claude to report after running the tests on a rewritten legacy module. N counts the cases that actually ran.

```
equivalence cases executed: N
```

The command gives its reasoning directly: a run that executed zero cases proved nothing, and "a suite that is green because everything skipped is not green." A passing status on its own is therefore not accepted as evidence that the new module behaves like the old one; the count has to be reported alongside it.